**A helper of mine takes the agent message event's type as a typed parameter. That enum type is missing in Anthropic's Go SDK v2, so what do I declare it as?**

Use the type that the SDK field has now. In Go SDK v2 (Claude API version 2026-10-21), required fields with one possible value use types from the `shared/constant` package. For the beta Managed Agents agent message event, that is `constant.AgentMessage`. The same swap applies to your own variables and struct fields that named a removed enum type. To get the value, where you once used the enum constant, call:

```go
constant.ValueOf[constant.AgentMessage]()
```

For a simple check on a response, comparing `event.Type` with the string `"agent.message"` is enough.